**Q: My understanding is that the earnings update template in anthropics/financial-services puts the summary first, then the results detail, and only after that the guidance. Correct?**

That order is right. The template is `report-structure.md`, a reference file of the earnings-analysis skill in the earnings-reviewer plugin, and it lays out the first five pages this way. Page 1 is the Earnings Summary. Pages 2-3 are the Detailed Results Analysis, with one page on revenue and one on profitability. Pages 4-5 are Key Metrics & Guidance, split into a page on business metrics and a page on guidance and outlook. The report continues past page 5 with an updated investment thesis and then valuation and estimates.